Dmitri writes invoicing software in PHP. He has an API key for Claude stored in an environment variable on his server, and he wants his code to pick it up from there instead of carrying it as text in a source file.

In the Anthropic SDK for PHP, the class that talks to the Claude API is `Anthropic\Client`, and it accepts the key through the named argument `apiKey`. Dmitri reads the `ANTHROPIC_API_KEY` environment variable with `getenv` and passes the result in:

```php
<?php

use Anthropic\Client;

$client = new Client(
  apiKey: getenv('ANTHROPIC_API_KEY') ?: 'my-anthropic-api-key'
);
```

The string after `?:` is a placeholder fallback, which PHP uses when the variable is unset or empty. With `$client` built, Dmitri sends requests through `$client->messages->create()`.